**Q: Proxy log shows a request or two lasting about 20 minutes, then 502s and 504s. Claude apps gateway, and the model's only upstream is `provider: anthropic`. I was about to bump `timeouts.upstream_ttfb_ms`. Right knob?**

No, leave `timeouts.upstream_ttfb_ms` as it is for this fix. When `provider: anthropic` is the model's only upstream and your proxy logs one or two roughly 20-minute requests followed by `502` or `504` errors, raise Claude Code's `CLAUDE_STREAM_IDLE_TIMEOUT_MS` in a gateway policy.

About 20 minutes is the thinking pause that the default value, `300000`, covers on this kind of upstream. Add the higher value as an `env` entry in the `gateway.yaml` policies that deliver Claude Code settings, restart the gateway, and have developers restart Claude Code.